**Q: I administer our Zoho CRM setup. My understanding is that the Zoho CRM server in the Claude marketplace mostly reads structure like modules and layouts, but can also add a field. Correct?**

That matches the tool list. The Zoho CRM MCP (Model Context Protocol) server in the Claude marketplace includes six "Get" tools for this part of the CRM: `Get_Organization`, `Get_Modules`, `Get_Module`, `Get_Fields`, `Get_Layouts` and `Get_Layout`. Modules and layouts each have a plural and a singular tool, while fields have only the plural `Get_Fields`. Alongside these sits `Create_Field`, which is the one tool among the organization, module, field and layout names that creates something. No tool for creating a module or a layout appears in the listing.